Before any quote goes out to a customer, the owner of a landscaping business wants to read it. Her agent, built on the Claude API, currently mails quotes by calling the mail provider from the shell:

```
bash -c "curl -X POST ..."
```

That call is hard to gate. The harness, which is the developer's code for handling Claude's tool calls, sees only a command string shaped like every other bash command, so it has no dependable place to stop and ask her.

A dedicated `send_email` tool is easy to gate. The developer defines it with typed arguments, and whenever Claude calls it the harness knows that a message is about to leave. It shows the owner the draft and sends only once she confirms. Sent messages are hard to reverse, which makes them natural candidates for this treatment.